`fallbacks` is the server-side Claude API feature that Rust programs use for refusal fallbacks, where a refused request goes to a fallback model. It stands in for refusal fallback middleware, a helper that the beta Anthropic Rust SDK (the `anthropic` crate) does not have. Some platforms lack server-side `fallbacks`. On those, your own code has to notice the refusal and retry the request on the fallback model.